**Q: How does Base44 test a new Claude model?**

Base44, the vibe-coding platform whose app generation engine runs on Claude models, puts each new Claude model through evals (evaluation tests) across different app types. Anthropic's July 2026 customer story lists three things those evals measure: latency, cost, and build errors. The team also runs tests of another kind, such as building a Minecraft clone, to see how a model handles game physics and mechanics. With Claude Fable 5, the team noticed that it finished tasks in far fewer turns and built more complete apps from the first prompt, and it then gave the model work once reserved for its most senior engineers.